**The offline installer variant of Claude Desktop on 3P**

The offline installer variant of Claude Desktop on third-party (3P) removes the need for `downloads.claude.ai`, the host that standard installs use for the VM workspace bundle and Claude CLI binary. The inference provider then becomes the only required egress, under two conditions. All six Anthropic connections must be off: crash reporting, product analytics, non-essential services, auto-updates, the model catalog, and the Web Fetch domain check. The device must also use neither the Enterprise Admin Console nor the optional features that add connections.